**Controlling Claude Desktop with or without an MDM tool**

An Enterprise plan owner who wants to manage Claude Desktop but has no mobile device management (MDM) tool can set several controls in Organization settings, which is in beta. That path is enough unless the owner needs what an MDM key adds. It is an Enterprise plan option. The mechanism that administrators on both Team and Enterprise plans have for controlling the app is system policies.